**What the `managed_agents` cookbook directory holds**

The `managed_agents` directory of the GitHub repository anthropics/claude-cookbooks is a collection of notebooks about Claude Managed Agents, Anthropic's hosted runtime for stateful, tool-using agents. Full runnable apps built on Managed Agents are kept in a different repository, anthropics/claude-quickstarts, in its `managed-agents` directory: https://github.com/anthropics/claude-quickstarts/tree/main/managed-agents. The cookbook directory name uses an underscore, and the quickstarts directory name uses a hyphen.